For 2026, 81% of surveyed organizations planned to take on more complex AI agent use cases, with 39% developing agents for multi-step processes and 29% deploying them for cross-functional projects. These figures describe plans and not completed deployments, since respondents gave them in late 2025. They were gathered by Anthropic and the research firm Material and appear in The 2026 State of AI Agents Report.